Before retrying a Claude request on another model with a credit, an application has to answer two questions: was the request refused, and did the refusal include a token? Not every refusal does. In the Python SDK, with the fallback credit beta header `fallback-credit-2026-07-01` set, both answers come from `response.stop_details`. Its `type` equals `"refusal"` for a refused request, and its `fallback_credit_token` holds the token when there is one.

```python
token = None
details = response.stop_details  # response from client.beta.messages.create
if details and details.type == "refusal":
    token = details.fallback_credit_token

has_credit = bool(token)
```

The `details and` check covers responses that have no stop details.